The TypeScript LSP plugin for Claude Code is used through plain-language requests to Claude. With the plugin installed, its claude.com marketplace listing suggests asking Claude to "go to the definition of this function", "find all references to this variable", or "check for type errors in this file". These examples match the plugin's go-to-definition, find references and error checking features for TypeScript and JavaScript.